**Can I shut the new release down first and sort out configuration afterward? I turned on a few settings after upgrading self-hosted Claude Managed Agents.**

Don't stop it yet. Some settings have to be undone while the new release is still running, and TLS for the egress gateway is one of them. For each setting that you added since the upgrade, find its rollback steps in the documentation that ships in the new release's archive, and keep a record of what you undo. Also read `CHANGELOG.md` in that same new archive. It lists extra work needed to go back from each release, and that work gets added to the preparation steps that redeploying and restoring share.